Before any new software reaches the sales floor, a procurement analyst at a logistics firm records which company stands behind it. A colleague has asked to add a sales plugin to Claude, and the plugin's name contains two names, so the analyst needs to know how they relate.

The plugin is Highspot by Seismic, and its listing in the Claude marketplace, at claude.com/marketplace/plugins/highspot, states the relationship in one line: "Part of Seismic, the Go-To-Market Performance company." By the listing's account, then, Highspot by Seismic belongs to Seismic, and Seismic is the company name to enter in her record. The phrase "the Go-To-Market Performance company" is how the listing describes Seismic, so if she copies it into her notes she can quote it and attribute it to that page.